# How organization plugin sync reaches a repository on claude.ai

An organization on claude.ai can hand out plugins that it writes itself by keeping them in a Git repository and syncing that repository. The repository is a plugin marketplace, meaning that it contains a `.claude-plugin/marketplace.json` file listing each plugin and its location. It is added on the **Plugins & skills** page of **Organization settings**, which may instead be named **Plugins**. The plugins then appear to members under **Customize > Plugins**, with whatever availability the organization set. A member whose sidebar has **Plugins** in place of **Customize** finds them under **Plugins**.

Members never touch the repository in this arrangement. They need no access to it, and their personal Git credentials play no part. Sync reads the default branch through a connection that belongs to the organization, and the repository's host decides which one:

| Repository host | Connection that sync uses |
| --- | --- |
| github.com | The Claude GitHub App |
| A GitHub Enterprise Server host | The organization's GitHub Enterprise App |
| gitlab.com or self-managed GitLab | The access token in the organization's GitLab configuration for that host |

GitLab configurations are in public beta and are used only for plugin marketplace sync.

The default branch also governs updates. A marketplace has a **Sync automatically** setting. On github.com, turning it on means that every push to the default branch syncs the marketplace, and Claude creates the repository's webhook itself. On GitLab, sync likewise reads the project's default branch, and with the setting on, a push to any other branch does not start a sync.